# Decision guide: which API can carry search results on your platform

Search results are `search_result` content blocks, which let Claude cite your own documents by the source and title you supply. Before building a retrieval-augmented generation (RAG) feature with them, settle three questions in order.

**1. Does the model matter?** It doesn't restrict you. Search results work on every Claude model, and each platform listed below supports them for all models.

**2. Where does the application run?** The platforms fall into two groups.

| Platform | Messages API | Managed Agents |
| --- | --- | --- |
| Claude API | Available | Available |
| Claude Platform on AWS | Available | Available |
| Claude Models on Google Cloud (Anthropic managed) | Available | Available |
| Amazon Bedrock | Available | Not listed |
| Amazon Bedrock (bedrock-runtime) | Available | Not listed |
| Claude Models on Google Cloud (Google managed) | Available | Not listed |
| Microsoft Foundry | Available | Not listed |

Similar names land in different groups. Claude Platform on AWS has both APIs, while the two Amazon Bedrock entries have the Messages API. On Google Cloud, the Anthropic managed offering has both, and the Google managed offering has the Messages API.

**3. Do users need to see citations?** On a platform that offers both APIs, this can decide the matter. With the Messages API and citations enabled, Claude attaches citation references to the text blocks that use a search result. In Managed Agents, `agent.message` events come without citations, even if every block has `citations.enabled` set to `true`. A product that displays a source beside each claim therefore fits the Messages API.